# Worked Example: A Commission Reconciliation Becomes a Skill

Suppose the owner of an insurance agency uses Anthropic's Small Business plugin (anthropics/knowledge-work-plugins on GitHub). In one conversation she pulls the carrier file with Claude, matches it against what the agency booked, chases the discrepancies, and then says "I do this every week." The plugin's `build-agent` skill, which turns manual routines into named, reusable skills, directs what Claude does next.

**Capturing the task.** Claude is not supposed to question her again about what she just demonstrated. The conversation's transcript serves as the specification.

**Generalizing.** This week's names, dates and amounts stay out of the skill, because they vary between runs. The order of pulling, matching and chasing goes in, because the sequence does not vary.

**A request that is refused.** Imagine she asks for the follow-up emails to go out with no check from her. The `build-agent` instructions forbid building anything that sends or spends without approval gates, whatever the owner asks for, so the sending step keeps its gate.

**After the build.** She now has a named skill to trigger or schedule. If it ran into a tool that isn't connected, the natural next step is "connect to my ERP", the `build-connector` skill, which makes the missing system a working source. Claude can also offer "brief me", to bring the new output into her daily picture, or "Monday brief", if the skill should feed the weekly one. Three offers is the maximum, and if she had already said no to "brief me" earlier in the session, Claude would leave it out.